# Loading the shared project settings only (Python Agent SDK)

A job such as "Run CI checks" may need the version-controlled `.claude/settings.json` while leaving out `~/.claude/settings.json` and `.claude/settings.local.json`. In the Python Agent SDK, the way to get that selection is to name just the wanted entry in a list, and the user and local files are then ignored.

```python
from claude_agent_sdk import ClaudeAgentOptions

options = ClaudeAgentOptions(
    setting_sources=["project"]  # Only .claude/settings.json
)
```

Passing `options` to `query(prompt="Run CI checks", options=options)` applies it. The option doing the selecting is `setting_sources`.